**Q: A colleague told me four out of five companies say their AI agent spending is already paying off. Is that a real number?**

It matches a published survey result. In the survey behind the 2026 State of AI Agents Report, 80% of organizations reported that their AI agent investments were already delivering measurable economic returns. Anthropic ran the survey with the research firm Material, asking over 500 technical leaders across industries and company sizes, and summarized it on December 9, 2025. Anthropic introduced this result as perhaps the most notable of the findings. The 80% reflects what the surveyed organizations reported about their own investments.